The prefix `io.modelcontextprotocol/` is reserved inside the `metadata` object of a skill's frontmatter, which is the YAML header of its `SKILL.md`. Under SEP-2640, the Final MCP Skills Extension proposal created 2026-04-23, keys that start with it are for metadata defined by MCP extensions. The Skills Extension as accepted defines no such keys itself. Implementations SHOULD ignore any key under the prefix that they do not recognize.